**What `ant apply` covers and which version it needs**

`ant apply` syncs files in a repository with Managed Agents resources on the Claude API, and it is the recommended flow for defining six kinds: agents, environments, skills, memory stores, vaults and deployments. Each resource gets one file, except a skill, which gets a directory. The command requires version 2.18.0 or later of Anthropic's `ant` CLI, because earlier releases can refuse to apply some agents and deployments.

```sh
ant --version
ant apply agents/summarizer.md environments/cloud.yaml
```